A technology transfer officer wanted to know which businesses in his country were publishing on battery recycling. Down the hall, a librarian was helping a lecturer find a journal that would publish openly without charging her.

Both questions fit the OpenAlex connector for Claude. Its marketplace listing says the connector, built on the OpenAlex index of scholarly research, answers the questions that research offices, libraries and funders ask. Its examples include finding the researchers at a university who work on a topic, the open-access journals in a field with no fees, and the companies in a country publishing on a technology. The officer can name the country and the technology; the librarian can name the lecturer's field and ask for no-fee open-access journals.